**Memo: does a cheaper Claude model make cache breaks harmless?**

Someone proposed that moving to a smaller model would let us edit prompts freely during long Messages API conversations. A cache break means that a request must write prompt tokens to the cache again instead of reading them. Anthropic's October 20, 2026 test priced the prompt side of one request on a cached conversation of about 101,000 tokens, at list prices with the 5-minute cache.

Claude Fable 5.1 paid $1.26 after a system prompt edit and $1.02 after a top-level effort change. The cache-preserving alternatives came to $0.026 for a mid-conversation system message and $0.025 for a per-message effort change.

Claude Sonnet 5.5 paid $0.25 for the edit and $0.20 for the top-level change, against $0.010 for either alternative.

Claude Haiku 5.5 paid $0.063 for the edit and $0.052 for the effort change, while a read cost $0.005. Those requests exceeded 100,000 prompt tokens, so Claude Haiku 5.5 was billed at its long context prices.

The dollar penalty shrinks with the model, yet on each of the three the break cost at least ten times the cached option.

A second problem does not shrink. Every measured request sent an earlier thinking block back. The edits went through because `prefix_mismatch_behavior` was left unset and the API let the failing thinking blocks pass in those tests. On the Claude API, that system prompt edit can get a 400 error on Claude Fable 5.1, Claude Opus 5.5, Claude Sonnet 5.5, and Claude Haiku 5.5.

I recommend using system messages and per-message effort changes on whichever model we pick.